**Odd result: the self-test's unedited replay reported a dropped thinking block. I didn't change the conversation, so how can it mismatch?**

Something between the probe and the Claude API changed it for you. In the `drop_block_probe.py` self-test, the honest replay resends a freshly minted thinking block with no edits, and on a preserved-thinking model such as Claude Fable 5.2 it should return `input_transformations: []`. A drop there means a component in the request path is already editing the history, so the prefix no longer matches what the block's signature recorded. Likely culprits are a proxy, an SDK middleware or a serializer. Stop measuring, treat this as your first finding, and record both replay responses in your report.